**Q: I'm new to this and trying to follow cargoes and trades. Which tools in the Kpler plugin for Claude should I know about?**

Among the tools listed for the Kpler MCP connector in the Claude marketplace, these six relate to cargo and trade:

- `kpler_get_cargo_fleet_metrics`
- `kpler_get_fleet_metrics_vessels`
- `kpler_get_flows`
- `kpler_get_lng_diversions`
- `kpler_get_port_calls_v1`
- `kpler_get_trades`

Two small details in the names are easy to miss: the port call tool ends in `_v1`, and one tool is specific to LNG diversions. You can ask Claude about flows, trades or port calls in plain English instead of writing API calls or SQL, and every operation leaves Kpler's data unmodified because the connector is read-only.